Expect to move between an AWS site and an Anthropic site twice during onboarding. You start in the AWS Console by signing up on the service page, and a redirect takes you to `platform.claude.com/partner-signup` to set up the Anthropic organization. Back in the AWS Console, you create a workspace and record its ID. The last hop goes to the Claude Console, where sign-in is federated through AWS IAM. Those are the four phases of account setup for Claude Platform on AWS.